**Disable bypass permissions mode and Allow Auto mode**

Two fields on the **Capabilities** page of the Enterprise Admin Console, under **Organization settings > Desktop 3P**, govern which permission modes are available in Claude Code in the terminal. **Disable bypass permissions mode** makes Claude Code refuse bypass permissions mode. **Allow Auto mode** is a switch, and when an administrator turns it off, developers can't use Auto mode.